A .NET ticketing system for a concert venue is getting suggested replies from Claude, routed through AWS. The developer wants a clear failure at startup when credentials are missing.

Anthropic's C# SDK offers `AnthropicBedrockClient` in the `Anthropic.Bedrock` namespace for Amazon Bedrock. Credentials come from awaiting `AnthropicBedrockCredentialsHelper.FromEnv()`, and the `?? throw` expression raises an exception if that returns null. `Messages.Create` then sends the request, here to Claude Opus 4.6:

```csharp
using Anthropic.Bedrock;
using Anthropic.Models.Messages;

AnthropicBedrockClient client = new(
    await AnthropicBedrockCredentialsHelper.FromEnv()
    ?? throw new InvalidOperationException("AWS credentials not configured.")
);

var response = await client.Messages.Create(new MessageCreateParams
{
    Model = "global.anthropic.claude-opus-4-6-v1",
    MaxTokens = 256,
    Messages = [new() { Role = Role.User, Content = "Hello, world" }],
});
```

Claude Opus 4.6 doesn't support API version `2026-10-21` on Bedrock, so pin an SDK version that predates that default.